Ambiguous column errors in SQL are prevented by prefixing every column name in a JOIN with its table's alias. In the cohort retention fragment below, `c.user_id` and `a.user_id` show which of the two joined tables each `user_id` belongs to:

```sql
FROM cohorts c
LEFT JOIN activity a ON c.user_id = a.user_id
GROUP BY c.cohort_month
```

The rule to always do this, along with the fragment itself, comes from `sql-queries`, a skill for Claude in the Data Analyst plugin of anthropics/knowledge-work-plugins.